`user_ids[]` set to the project owner's ID, with `project_ids[]` omitted, is the List chats query for exporting the owner's chats before a project in the new projects experience (one ongoing conversation that Claude coordinates) is deleted. This Compliance API call, for Claude Enterprise organizations, has no project filter because Delete project can affect chats in any project or in none. The delete response does not name those chats.

```bash
curl --fail-with-body -sS -G \
  "https://api.anthropic.com/v1/compliance/apps/chats" \
  --data-urlencode "user_ids[]=$OWNER_USER_ID" \
  -H "x-api-key: $ANTHROPIC_COMPLIANCE_ACCESS_KEY" \
  -H "anthropic-version: 2026-10-21"
```